**Is there a full working example of a Zoom App anywhere in Claude's Zoom plugin, or only fragments?**

There is a full one. The Zoom plugin, a partner-built Claude plugin in the anthropics/knowledge-work-plugins GitHub repository, includes an example titled "Quick Start - Hello World Zoom App" in its `zoom-apps-sdk` skill. The example is described as a "Complete working Zoom App with Express backend and SDK frontend."

The backend is `server.js`, an Express server that handles the session cookie, security headers and the Zoom OAuth flow. The frontend is `public/index.html`, a page that loads the Zoom Apps SDK and shows where the app is running. A `package.json` and a `.env` template complete the project. The file is at `partner-built/zoom-plugin/skills/zoom-apps-sdk/examples/quick-start.md`.